A Claude Code artifact, the live web page that a session builds from its work, keeps one link across its revisions. Every publish is a new version at that same link, and version history lets the user restore at any time. A gallery lets users browse and manage all the artifacts they have made. Anthropic described these features in its June 18, 2026 announcement.